`claude_project_sync_source_created`, `claude_project_sync_source_deleted` and `claude_project_sync_source_updated` track the sync sources of a Claude project in the Compliance API feed (`GET /v1/compliance/activities`). The `created` type means a sync source was connected to the project's knowledge base, and `deleted` means one was disconnected from it. The `updated` type means a sync source's configuration was changed.